Once a tile of the beta Access Transparency transparency log has filled, its contents never change, while a tile that is still filling gets superseded as the Merkle tree grows. The Compliance API signals this difference in its caching headers. The superseded kind, a partial tile, comes with `Cache-Control: private, no-store`. The unchanging kind, a full tile, comes with `Cache-Control: private, max-age=604800, immutable`.